**Getting DHS microdata versus aggregate indicators**

Anyone seeking individual-level survey records (microdata) from The Demographic and Health Surveys (DHS) Program goes through DHS's existing registration flow, which continues to govern that access. An AI tool cannot obtain those records through the program's Claude marketplace integration, because the listing says "No individual-level survey records are exposed." That integration, which queries only the public aggregate-indicator API, is the Demographic and Health Surveys MCP, where MCP stands for Model Context Protocol.